A wildlife rescue center has an agent sort the week's intake notes into spreadsheets. Its developer has been asking the agent to paste each spreadsheet into its chat reply and then copying the text out by hand.

Claude Managed Agents on Claude Platform has a direct route for this. A session is one run of an agent, and files that the agent wrote to `/mnt/session/outputs/` during that session can be listed and then downloaded through the `/v1/files` endpoints. The listing is a `GET` request with the session ID in the `scope_id` query parameter. With cURL:

```bash
curl "https://api.anthropic.com/v1/files?scope_id=$SESSION_ID" \
  -H "x-api-key: $ANTHROPIC_API_KEY" \
  -H "anthropic-version: 2026-10-21" \
  -H "anthropic-beta: managed-agents-2026-04-01"
```

The request carries three headers: the API key, the API version and the beta header `managed-agents-2026-04-01`. Once the agent saves its spreadsheets in that directory, the developer lists them and downloads each one from `/v1/files/$FILE_ID/content`.